**Service account workspace endpoints (Claude API)**

Add Workspace To Service Account, List Workspaces For Service Account and Remove Workspace From Service Account are three beta Organization endpoints in the Claude API:

```
POST   /v1/organizations/service_accounts/{service_account_id}/workspaces
GET    /v1/organizations/service_accounts/{service_account_id}/workspaces
DELETE /v1/organizations/service_accounts/{service_account_id}/workspaces/{workspace_id}
```

The first adds a workspace to a service account, the second lists its workspaces, and the third removes one workspace from it. All three require an OAuth access token with the `org:admin` scope, and Admin API keys are not accepted.